**We have a monorepo on GitHub, and our skills currently sit in `tools/agent-skills/`. What would we need to change for a Claude Managed Agents session to pick them up from the repository, and when does it look?**

Move them to a `.claude/skills` directory at the root of the repository. That root-level directory is where Claude Managed Agents discovers skills from a GitHub repository, so it is the layout to adopt in place of `tools/agent-skills/`.

Discovery happens at session start. A session is one run of your agent, created with `POST /v1/sessions`, and it finds the repository's skills as it begins. Have the skills in place in `.claude/skills` before you start the session that should use them.